Claude Models on Google Cloud (Anthropic managed) is the Google Cloud offering to use when a company wants to give customers Enterprise Frontier Safeguards (EFS) with a supported Claude Opus, Sonnet or Haiku model. Examples include Claude Opus 4.8, Claude Sonnet 4.6 and Claude Haiku 5.5, all in beta on the Messages API. Its counterpart, Claude Models on Google Cloud (Google managed), supports EFS for customer traffic with Claude Fable 5.2, Claude Fable 5.1 and Claude Fable 5 and lists nothing from the other families.